A developer-tools manager has listed the hosts that her teams' Claude Code sessions call, one of which asks for a sign-in. She wants to allow them through the company's new gateway but can't find a Bundles tab.

The Claude Code self-hosted Agent Proxy (public beta) depends on Claude Tag for this. The **Bundles** tab appears once Claude Tag is set up and turned on, so that is her first step. Saving a bundle takes an Owner or a Claude Tag admin.

A Claude Tag bundle allows hosts for sessions. In a finished setup, the bundles apply to the sessions on her self-hosted runners and allow every host those sessions need. Where a host needs a sign-in, as one of hers does, the bundle includes a credential for it.